While recording a demo of a recipe-planning assistant, a developer runs a command to list a session's events. An interactive browsing view opens where she expected results printed in her terminal, which spoils the recording.

That view is the interactive explorer. In the `ant` CLI for Claude Platform, list commands open it by default when they run in a terminal. Adding `--format auto` overrides the explorer, so the output is printed. For a Claude Managed Agents session, this command prints the text of the first block of each agent message, unquoted:

```bash
ant beta:sessions:events list \
  --session-id session_01JZCh78XvmxJjiXVy3oSi7K \
  --type agent.message \
  --transform 'content.0.text' \
  --raw-output \
  --format auto
```

The default belongs to list commands in general, so the same flag applies when she runs another one, such as `ant beta:agents list`.